A developer reading through Anthropic's computer-use-best-practices quickstart, in the claude-quickstarts repository, searched the tools folder for the code behind the feature that lets the working model ask a stronger one for guidance. He found nothing.

The experimental advisor tool is the one tool in the quickstart not defined in `computer_use/tools/`. It runs entirely on Anthropic's side, so there is no client-side `execute()` to read.

The loop still has work to do around it. It declares the advisor in the `tools` array. It appends an advisor-usage section to the system prompt, covering timing guidance and how to weigh the advice. When advice arrives, the loop renders it in dim text, and it round-trips the result blocks on later turns. After every `cfg.advisor_reminder_interval` turns without an advisor call, it appends a short reminder to a tool result.